Exact Claude Tag charges come from the invoice. For a rough picture of how channel spend in Slack divides among kinds of work, pick a period and read each billed category's share of the total. Engaged, Proactive and Scheduled work each get a share, while Monitoring is marked as not billed. Those approximate shares are what the Claude Tag analytics page at `claude.ai/analytics/claude-tag` displays.